**`zoomSdk.config` in the guest mode example**

`zoomSdk.config` is the first SDK call in the guest mode example of the Zoom plugin, which lives in Anthropic's `knowledge-work-plugins` repository. The example imports `zoomSdk` from the `@zoom/appssdk` package and configures it before detecting the user's authorization state. It declares four capabilities, `getUserContext`, `authorize`, `promptAuthorize` and `onAuthorized`, and passes the version `'0.16'`.

```javascript
import zoomSdk from '@zoom/appssdk';

await zoomSdk.config({
  capabilities: ['getUserContext', 'authorize', 'promptAuthorize', 'onAuthorized'],
  version: '0.16'
});
```